A freelancer began a long refactoring chat while signed in to Claude Code with her Claude plan. Later she switched to a client's Console API key and tried to carry on with the same conversation, but Claude Code stopped before continuing.

The stop is intended. Claude Code 2.1.348 (December 15, 2026) changed VS Code and `claude -p`, the non-interactive mode, to stop before a Claude plan's chat continues on a Console API key.

How she goes on depends on where she works:

- In VS Code, she uses `/fork`.
- With `claude -p`, she adds either `--fork-session` or `--allow-account-switch` to the command.

Any script of hers that continues a plan-started chat with `claude -p` under a Console API key needs one of those two flags, or it will stop at that point.